**I assumed Claude for PowerPoint only pays attention to my template when it makes brand-new slides. When it edits one I already have, does it ignore the styling?**

That assumption is off. The Claude for PowerPoint add-in applies its template awareness to edits as well as to new slides. It reads four things from your deck: the slide master, the layouts, the fonts, and the color scheme. It then uses them whether it is generating a slide or changing an existing one. The aim is template compliance, meaning the slides stay within your template without picking up off-brand elements. Because that is an aim rather than a guarantee, review the changes before you finalize the deck.